Dozens of landscaping firms share one quote-writing tool, and its developer has been pasting each firm's name at the top of the prompt to mark whose request it is. The qualifying firms are about to move to a separate AWS account where Claude requests on Amazon Bedrock aren't retained.

That account is set up for zero data retention (ZDR), and the identifier it calls for is the user profile ID. Each request sent there for an eligible end customer, here a landscaping firm, includes that firm's user profile ID in the request body. The developer looks up the ID for the firm being served and adds it while building the request.

The move happens only after the Anthropic account team confirms that ZDR is on. Firms that aren't eligible, and the company's own usage, go through another AWS account that isn't opted in.